A finance student checking a generated earnings preview wonders how its margin, multiple and growth figures were worked out. The earnings-preview-single skill in the S&P Global plugin gives Claude three example appendix formulas, and they show the arithmetic.

Gross margin is gross profit over revenue: $37.2B / $152.3B = 24.4%.

LTM P/E is the share price over the total of four quarterly EPS figures, Q1 through Q4. In the example, $172.35 / ($1.47 + $1.84 + $1.53 + $1.80) = $172.35 / $6.64 = 25.9x.

Revenue y/y growth subtracts the year-ago quarter's revenue from the current quarter's and divides by the year-ago figure: ($165.8B − $160.8B) / $160.8B = +3.1%, comparing Q3 FY26 with Q3 FY25.

In an actual report, each of these inputs appears as a link to its own appendix row.